`thinking_mismatch_allowed` is the entry that lists a thinking block which failed the prefix check, the Claude API's test that the conversation before the block is unchanged, on a request that got no error. It was observed on Claude Haiku 5.5 even with thinking disabled: an edited history sent with the beta header alone listed it. Blocks already in the history are therefore still checked in that mode. Because `drop_block` isn't available there, either keep the history append-only or strip the thinking blocks starting at the edited turn.